**My handler for the run's "ending notice" never fires**

*I read that in Claude Managed Agents (beta) the agent gets an ending notice when a dynamic workflow run finishes. I'm waiting on `agent.thread_message_received` to catch it. Wrong event name?*

No event name will work, because the notice is not an event. The server delivers it to the agent after `workflow_run.status_ended`, and it appears on no stream, so an `agent.thread_message_received` from the run is not coming.

Your client sees what the agent does next: it takes a turn on the notice, and that turn's events are on the stream. For how the run itself ended, read `result.type` on `workflow_run.status_ended`. For evidence that the agent has read the notice, wait for a `session.status_idle` with `stop_reason` `end_turn` that your own request didn't cause.